A startup's chief operating officer has a quick screening memo on the company's new name. She asks outside counsel what more a formal opinion would involve and why the memo isn't enough.

The `clearance` skill that produced it, from the `ip-legal` plugin in Anthropic's anthropics/claude-for-legal repository, spells out the difference. According to the skill, a trademark clearance opinion needs two things. The first is a full professional search covering TESS, state registries, common law sources, international registries, domain and social, and trade dress and design marks where relevant. The second is attorney judgment on likelihood of confusion, which the skill says depends on factors that a structured triage cannot fully assess. The output of `/ip-legal:clearance` is a first pass that supplies flags ahead of that work. The professional search and the attorney's evaluation remain to be done.